**When a new model ships, can't I just read its public benchmark scores to know if it's better for my research?**

Those scores won't tell you much. The Claude Academy course AI Fluency for Scientists (beta) points out that new models come out often and that their public scores say little about your own work. It recommends building a personal benchmark, a repeatable way to measure whether AI is improving at the tasks you care about. Once you have it, you can tell in minutes whether a new model is better at your work. The course's section "Set benchmarks for the progress that matters to you" also has you decide in advance what you will do when a model does improve.